`MODE_EXIT` is the notice that ends an orchestration mode (session-wide default fan-out to parallel subagents) in Anthropic's Python example for the Claude API. It is sent a single time, as a mid-conversation system message on a model and platform that support those. The orchestration tool itself is not removed or replaced. The same Workflow tool stays available and returns to per-request opt-in.

```python
MODE_EXIT = (
    "Orchestration mode is off. The Workflow tool's standard opt-in rule applies again."
)
```